**OAuth discovery for Claude connectors**

OAuth discovery is the step in which Claude, on claude.ai or in the desktop app, finds out how to sign in to a Model Context Protocol (MCP) server that is used as a connector. Claude performs it whenever the server requires authentication, and it has to happen before Claude can connect. When discovery fails, Claude may report "Couldn't reach the MCP server", even in cases where the MCP endpoint itself is perfectly reachable.